A sports-league app summarizes every weekend fixture with an agent, and its developer now holds a printed plan from Sunday's job. One stage name in the printout is longer than the name her client logged, and she suspects that the agent made the plan up.

The plan is a dynamic workflow in Claude Managed Agents (beta). Since the agent rewrites it from its own context, the check is to compare its phase names with the `workflow_run.created` event of the same run. That event cuts names to 64 characters, so a long phase name shows up shortened there, and this difference alone is not a mismatch.

Names that differ in other ways mean the workflow counts as not obtained. She then works from the run's events and threads: the phases, each thread's first input, and the `system` of workflow-defined agents. Repeating the job would not help, because a new run has a new workflow.